Gareth's team at a travel booking company delegates code reviews in Claude Code. Interface code and server code need different checks, and the results depend on whether whoever wrote the prompt remembered to mention the right ones.

Custom subagents with preloaded skills fit this. Each subagent is a markdown file in `.claude/agents`, and the skills listed in its `skills` field load in full when it starts. The pattern works well for isolated task delegation with specific expertise, for cases where different subagents need different skills, and for enforcing standards in delegated work without relying on prompts. Gareth confirms the skills exist in `.claude/skills`, then defines a frontend reviewer and a backend reviewer, each listing its own skills. Built-in agents such as Explore and Plan don't preload skills, so these reviewers have to be custom subagents.